# Reference: What the `/doctor` Checkup Covers in Claude Code

`/doctor` is a setup checkup that you run at the Claude Code prompt. It can both diagnose problems and fix them, in a fixed order: Claude reports what it found, then asks for your confirmation before changing anything.

| Area | What Claude examines or offers |
| :- | :- |
| Installation health | Duplicate or leftover installs, `PATH` problems, settings files that cannot be parsed, and whether your release channel has a newer version |
| Extensions | Unused skills, MCP servers and plugins weighed against their context cost, plus slow hooks |
| `CLAUDE.md` files | Local files that duplicate checked-in ones, and checked-in content that Claude could derive from the codebase |
| Permissions | An offer to make auto mode your default permission mode, and an offer to pre-approve read-only commands that keep getting denied |
| Usage | The changes that `/usage` recommends for lowering plan usage, measured over the last 7 days |

Two rows need more detail. In the `CLAUDE.md` area, some always-loaded guidance remains after duplicates and derivable content are identified. Claude offers to migrate it into skills and nested `CLAUDE.md` files, both of which load on demand.

The usage row has conditions. It applies on a Pro, Max, Ultra, Team or Enterprise plan, it requires Claude Code v2.1.305 or later, and `/doctor` leaves it out while Remote Control is connected. Claude proposes the usage changes that it is able to make and presents the rest as advice, for instance a command for you to run.

If you want only read-only installation diagnostics and do not want to start a session, run this in your terminal instead:

```bash
claude doctor
```